A rejected field is a hard error for a Claude request, so something has to know what each model accepts before a request is built. The beta Swift package Claude for Foundation Models keeps that knowledge in five areas: image input, structured output, adaptive thinking, effort levels and sampling parameters. It selects request fields from them. These declarations are the capabilities of a `ClaudeModel`, and a built-in constant such as `.opus5_5` supplies correct ones without any setup.

```swift
let model = ClaudeLanguageModel(name: .opus5_5, auth: .apiKey("YOUR_API_KEY")) // .apiKey: development only
```